The Azure AI Foundry path of `/claude-for-msft-365-install:setup`, the wizard that configures the Claude Office add-in to call an organization's own cloud, has two prerequisites: a Foundry resource with at least one Claude model deployed, and the resource name. That name is the subdomain of the endpoint URL, so `https://contoso-foundry.services.ai.azure.com` gives `contoso-foundry`. The admin opens the resource in the Azure Portal, goes to **Keys and Endpoint**, and copies **KEY 1**. The wizard captures `azure_resource_name` and `azure_api_key`. No model configuration is needed, because the add-in auto-detects the Claude models deployed in the resource.